**Q: I'd like a chart of Claude Code tool calls by permission mode. My plan is to replay the mode-change events and work out the mode at each moment. Good idea?**

There's a more direct route. Claude Code's OpenTelemetry event `claude_code.permission_mode_changed` is logged for some permission mode changes, such as `Shift+Tab` cycling, an SDK `setPermissionMode()` call, approving a plan in the terminal, or leaving auto mode because it's no longer available. Since it covers only some changes, a replayed timeline can have gaps.

To group tool calls by the permission mode each was checked in, use the `permission_mode` attribute on the Tool decision event, `tool_decision`. That attribute requires Claude Code v2.1.301 or later, and a subagent's call reports the subagent's mode rather than the session's.